**$2,000 limit: monthly, or per check?**

*Someone on my team mentioned a $2,000 ceiling for risk detection in self-hosted Claude Managed Agents. I wrote it down as a monthly cap. Did I get that right?*

The period is a day. Risk detection has a daily spend limit of $2,000 USD, measured at list prices, and checks stop when they reach it. Correct your note, since treating it as a monthly number would understate what a month can cost. The spend comes from the reviews themselves: each one calls Claude Haiku 5.5 through your server's inference provider, which bills you for the calls. If you want spending to stay well under the limit, an administrator can select fewer agents to review.